Profile-based region lookup is new in the `anthropic` Python SDK 1.x. The Bedrock clients `AnthropicBedrock` and `AsyncAnthropicBedrock` now honour the AWS profile when resolving a region, using the region configured for the boto3 session / `aws_profile`. It is the last source consulted: `aws_region=` comes first and the `AWS_REGION` / `AWS_DEFAULT_REGION` variables come second, so the profile's region applies only when neither of those provides one.